**Q: I assumed the Anthropic SDK for Python likes small private helper functions everywhere, even ones used once. Is that what reviewers expect?**

No. The style notes in the SDK's CLAUDE.md contributor guide go the other way for single-use code: a helper that has only one caller should be inlined into that caller.

The deciding factor is repetition. When the same logic appears twice, the guide says to keep one helper for it. A quick check before extracting a function in anthropic-sdk-python is to count the places that need the logic. With one place, write it inline. With two, have both call a single helper.